**Q: Example prompt for getting Claude Code to turn a batch job into something serverless?**

A: Anthropic's Code Modernization Playbook gives this one:

"Convert the batch job in /inventory/daily_reconciliation to a serverless function written in Python3."

The prompt names where the existing job lives, the target form (a serverless function) and the language to write it in. It comes from the playbook's sample scenario for platform modernization, in which an unnamed retail chain used Claude Code to convert self-hosted infrastructure to AWS Lambda functions and turned its cron-based automation into real-time updates.